How a prompt is structured, how to be clear and direct, and how to assign roles are the first three subjects in Anthropic's course on engineering prompts for Claude. Their titles, in order from Chapter 1 to Chapter 3, are Basic Prompt Structure, Being Clear and Direct, and Assigning Roles. Together they make up the Beginner level of the Prompt Engineering Interactive Tutorial, hosted on GitHub in anthropics/courses.